A research group is prototyping an optional Model Context Protocol (MCP) add-on that changes shape almost weekly. Hannah, who coordinates the work, keeps answering emails from early adopters asking whether it is safe to build on.

A written stability statement answers them, and SEP-2133 (Final, created 2025-01-21) recommends one. MCP extensions, which are optional additions to the specification, SHOULD document their approach to backwards compatibility and stability. As one example, an extension MAY advertise itself as "experimental", which indicates that it may break without notice.

Hannah can describe the extension as experimental and write down how her group handles compatibility, so adopters know what to expect. The documentation is a SHOULD and the label is a MAY. SEP-2133 separately says breaking changes within an extension MUST use a new extension identifier. It is preserved as a historical record, and the current specification carries the authoritative requirements.